A publishing group runs two Claude organizations, one for its books division and one for magazines. Yusuf, a books editor who belongs to both, picked the magazine one from the list while logging in from Word. The add-in now says "Claude isn't available for your organization here", while his deskmates are working normally.

The Claude for Microsoft 365 add-in shows this message when a member can't use add-in sign-in in the organization that they chose. Settings from the Enterprise Admin Console apply only to members who sign in to the organization they were made for.

Because Yusuf chose another of the company's organizations, his admin asks him to select "Sign out" and sign in again. This time he picks the books organization, which shows "Enterprise 3P" under its name, checks that "Authorizing for" names it, and only then selects "Authorize".